# Troubleshooting: which part of AI Fluency applies to your problem?

The Claude Academy course "AI Fluency for small businesses" builds on the 4D Framework, the foundation of AI Fluency. Its four competencies are Delegation, Description, Discernment and Diligence, and together they sit at the heart of effective AI collaboration. The course groups them into two loops. The entries below match common difficulties to the relevant idea.

**Symptom: you cannot tell whether a task should involve AI at all.**
Turn to the Delegation-Diligence loop. Its purpose is to guide responsible decisions about when AI should be used and in what way.

**Symptom: the AI's first answer is not good enough.**
This is a case for the Description-Discernment loop. It produces higher-quality outputs through collaboration that goes back and forth between you and the AI, so continue the exchange instead of stopping at the first reply.

**Symptom: you mix up the two loops.**
Check what you are trying to settle. A question about whether and how to use AI belongs to Delegation and Diligence. A question about improving what the AI produces belongs to Description and Discernment.

**Symptom: AI saves you time, but customers notice no difference.**
The course sets a standard for this case. Every gain in efficiency should show up as better service for customers and as more time for high-value work. Look at where the saved time is going and redirect it toward those two results.